**Refusal fallback middleware does nothing on Bedrock, and there's no error**

*My Go client uses a Bedrock option, and I appended the refusal fallback middleware as the last argument to `anthropic.NewClient`. Claude Fable 5.2 refusals still come straight through. Option order doesn't matter, does it?*

In this case it does. When an Anthropic Go SDK client uses a `bedrock.With...` or `vertex.With...` option, the client-side refusal fallback middleware from `lib/betafallback` must be passed to `anthropic.NewClient` before that option. Placed after it, the middleware silently does nothing, which matches what you're seeing.

Move `option.WithMiddleware(betafallback.BetaRefusalFallbackMiddleware(...))` ahead of the Bedrock option in the argument list. Attaching it to a single call is no workaround: with either platform option, middleware passed on one call is also silently inactive.